At a family-owned furniture manufacturer, the lawyer who handles disputes has always judged how serious a case is by instinct. Nothing is written down, and he suspects a setup questionnaire will ask for documents he does not have. The cold-start interview in the `litigation-legal` plugin, from Anthropic's anthropics/claude-for-legal repository, allows for that situation.

The interview, which writes the house practice profile used across every matter, offers sensible defaults at each step. One example is a 3×3 severity-likelihood grid. It also keeps everything freeform-editable, so he can rewrite a default that does not suit his company. The plugin's README says of counsel in his position: "If you don't have a written framework yet, this is the thing that forces the articulation." He begins by running:

```
/litigation-legal:cold-start-interview
```